**From a 4-series Claude model: what takes the place of a budget on Claude Sonnet 5.6**

Developers who set a budget for thinking on Claude Haiku 4.5, or on Claude Sonnet 4, 4.5, or 4.6, choose one of five effort levels instead once their Messages API code targets Claude Sonnet 5.6. The field is `output_config.effort` (`outputConfig.effort` in Java and PHP, `OutputConfig.Effort` in C# and Go). Code from those same four models must also delete its sampling parameters, `temperature` being one example, since Claude Sonnet 5.6 answers them with an error.